**Q: I gave our batch logs to the code-modernization plugin's modernize-assess command. I assume it flags whichever part of the system takes the most total time as the operational risk?**

No, the flag goes by variance. In the optional production runtime overlay step, Claude gathers p50, p95 and p99 percentiles for key jobs or routes and tags each domain (a major functional area of the system) with two things: wall-clock cost and p99/p50 variance. The command tells Claude to call out the domain with the highest p99/p50 variance as the operational risk. Wall-clock cost is still recorded for every domain, but it is not what selects the one called out. This step applies only when telemetry such as your batch logs exists.